**Compliance API: the `user_preferences` endpoint**

```
GET /v1/compliance/organizations/{org_uuid}/user_preferences
```

This Compliance API endpoint returns text that each organization member saved in two places: **Instructions for Claude** in claude.ai and **Global instructions** in Cowork. It was added on October 15, 2026, and is in beta for Claude Enterprise organizations. Calls use the organization's existing Compliance Access Key and the `read:compliance_user_data` scope. Since January 5, 2027, the endpoint withholds the saved instructions of some members who were part of a domain claim or started moving their personal account's data into an organization.